**Claude Opus 5.6 as a Covered Model**

Claude Opus 5.6 belongs to the Covered Models, each of which has a data retention requirement to satisfy before you call it through Amazon Bedrock. The requirement is 30-day data retention, unless you qualify for zero data retention. Without confirmation of zero data retention from Anthropic or AWS, Claude Opus 5.6 runs only in a data retention mode that keeps prompts and responses, such as `aws_review`. In AWS GovCloud (US) the model is offered only with zero data retention, to customers eligible for Enterprise Frontier Safeguards.